Respiro, the stress management app by Kostiantyn Vlasenko, was developed with a multi-agent architecture that Claude helped him build. Vlasenko first used Claude to research how agent systems work and which Apple APIs could feed his stress-detection logic. The resulting setup included a TCA architect agent, a Swift developer agent, a Metal specialist, a code reviewer and more, all running in parallel across different modules.